# Lecture notes: how a self-hosted worker settles two versions of a memory

Topic: Claude Managed Agents (beta), self-hosted sandboxes, memory stores attached with `access: "read_write"`.

**1. Two copies exist.** The worker, which is the process you host, downloads the store into a sandbox directory. The agent's `write` and `edit` tools touch that local copy only. Store and sandbox are reconciled when the worker syncs.

**2. Definition.** Take the previous sync as the reference point. If a memory has changed on both sides since then, it is in conflict. Deleting counts as changing.

**3. The moment of resolution.** The worker decides at its next sync, after the agent's tool call has already returned.

**4. The three outcomes.**

- The store has a changed version and the sandbox file was edited: the file is replaced with the store's version.
- The store has a changed version and the sandbox file was deleted: the store's version is written into the sandbox again.
- The store's memory was deleted and the sandbox file was edited: the worker recreates the memory from the file.

**5. Consequence of points 3 and 4.** A successful `edit` call shows that the local file changed, not that the change will reach the store. Suppose the agent adds a line to `deadlines.md` while another session's update to the same memory lands in the store. At the next sync, the store's text overwrites the file and the added line is gone.

**6. Who finds out.** In the first two outcomes the agent loses its edit or its deletion and receives no notice of any kind. The worker logs a warning, and that warning is the only evidence of the loss.

**Exam question.** In which outcome does the sandbox's content win? Answer: the third, where the store's side is a deletion.